The `rbac_group_ids` parameter of `client.organization.invites.create` (Python SDK; Admin API `POST /v1/organizations/invites`) assigns Claude Enterprise groups to someone who has not joined yet. The groups are applied when the invite is accepted. Use it in place of the add-group-member endpoint, which returns 404 for non-members. Creating an invite needs `write:members`, and a non-empty `rbac_group_ids` also needs `write:rbac_groups`.

```python
import anthropic

client = anthropic.Anthropic()

invite = client.organization.invites.create(
    email="newhire@example.com",
    role="managed",
    rbac_group_ids=["rbac_group_01UvWxYzAbCdEfGhIjKlMn"],
)
```